Archive a Dream (`POST /v1/dreams/{dream_id}/archive`) in the Claude API answers a successful call with status 200 and the `BetaDream` object, which describes an asynchronous job that reorganizes a memory store. The example response has these fields: `id`, `type` (the value `"dream"`), `status`, `archived_at`, `created_at`, `ended_at`, `error` (with `message` and `type`), `inputs`, `outputs`, `instructions`, `model` (with `id` and `speed`), `output_behavior`, `session_id` and `usage`. Because the Dreams API is in research preview, this shape may change.